**Can I put a customer's app handle in `name` and their email address somewhere on a Claude Platform user profile?**

Neither fits. On a user profile, the record that identifies one end customer's Claude API traffic, `name` is optional, but when you send it the value should be the end customer's real-world name. For a company that means its legal name, if you know it. When the name is one you can't share, omit `name` and send `external_user_details.name_hash` in its place.

The email address itself has no field on a user profile. Send a hash of it in `external_user_details.email_hash`. You compute both hashes yourself, with a function you choose.